A logistics company runs a dispatch assistant on Claude and wants its workspace's safety records to land in its own AWS account. An engineer plans to reuse the team's existing archive bucket to save time.

Customer-owned storage, part of Enterprise Frontier Safeguards (EFS, in beta), fits the goal: it keeps a workspace's Sealed Safety Data in a bucket in your own cloud account. The archive bucket is the wrong choice, though, because the name you enter must not belong to a bucket you already own.

In the Claude Console, an Organization Admin opens the Data retention page, selects **Organization**, and clicks **Connect storage** under **Storage destinations**. In the dialog, select **Amazon S3** and click **Continue**. Then enter the AWS account ID and the AWS region where the bucket will be created, and type a fresh name under **New bucket name**.